**Q: Dashboard shows the service is healthy overall. Can I report it as fine?**

Not yet. Dashboards default to avg or sum across hosts or pods, and the `incident-investigate` checklist in Anthropic's claude-tag-oncall plugin warns that this default aggregation hides per-shard behaviour. Switch to max, or group by host, pod or shard, before saying "the service" is either fine or broken.

There is a reverse trap too. A consumer pinned to one series of a per-instance metric may be reading the last minutes of a dead instance. The checklist's remedy is to aggregate across series in the query and never to index into the list of series.